A backend developer at a travel agency is reviewing a colleague's monitoring script. It wraps the call that reads an MCP tunnel's certificates in a long loop meant to walk through batch after batch of results, and she doubts that the loop does anything useful.

Her doubt is justified. The script uses List Tunnel Certificates (`GET /v1/organizations/tunnels/{tunnel_id}/certificates`), a deprecated beta endpoint of the Admin API. A tunnel holds no more than two active certificates, and for that reason the list is not paginated. The endpoint does define an optional string query parameter named `page`, which probably inspired the loop, but one request is enough to see a tunnel's active certificates.

She can replace the loop with a single call. The review should also note that the endpoint will be removed after a migration window, with `/v1/tunnels` on the Claude API as its successor.